Multiphase sequencing is one of two ways of ordering work in the description of `Workflow`, the custom tool that runs subtasks as parallel agents in Anthropic's orchestration mode example (Claude API, Python SDK, `claude-opus-5-6`). It treats understand, design, implement and review as separate workflow calls, with results read between phases. The other ordering is named as a starting point:

```text
A useful default is hybrid: scout inline first to discover the work-list, then fan out over it.
```